`version` is both an argument to and a result of `client.beta.agents.update` in the Ruby SDK for Claude Managed Agents. As an argument, it is passed as `version: agent.version` along with the agent ID and the fields to change. On the returned agent, it holds the new version. Each version is immutable, so an update that changes the agent creates a new version and leaves the existing one as it was.

```ruby
updated_agent = client.beta.agents.update(
  agent.id,
  version: agent.version,
  system_: "You are a helpful coding agent. Always write tests."
)
puts "New version: #{updated_agent.version}"
```